**One step in our pipeline trims old messages from live chats, and we can't remove it before launch. Claude Sonnet 5.6 returns "bound to a different conversation." What can we do for now?**

That 400 comes from the prefix check: when you return a thinking block, the Messages API verifies that the system prompt, the tools and all earlier messages are unchanged. For an unavoidable edit, send the `thinking-binding-controls-2026-08-01` beta header and set `prefix_mismatch_behavior` to `"drop_block"` until that conversation ends:

```json
"thinking": {
  "type": "adaptive",
  "block_binding": { "prefix_mismatch_behavior": "drop_block" }
}
```

Java and PHP spell the field `prefixMismatchBehavior`; C# and Go use `PrefixMismatchBehavior`. Use it as a stopgap only, since dropping thinking blocks can raise output tokens.